**`predict()` in scANVI label transfer**

`predict()` is the method of the scANVI query model `scanvi_query` that produces the results of label transfer, as shown in the scvi-tools skill of Anthropic's bio-research plugin. Called without arguments, it returns predicted cell types. Called with `soft=True`, it returns prediction probabilities, and the largest probability for each cell, taken with `max(axis=1)`, serves as that cell's prediction score.

```python
adata_query.obs["predicted_cell_type"] = scanvi_query.predict()

soft_predictions = scanvi_query.predict(soft=True)
adata_query.obs["prediction_score"] = soft_predictions.max(axis=1)
```